Direct control over governance, and solutions fitted to its own workflows, were the two aims that led MVB Bank to develop its AI automation internally. Buying from a third party would have worked against both, as Anthropic's case study tells it: the bank's business lines would have been forced to adapt to the purchased tool, and MVB, as a regulated bank, would have taken on another vendor to govern.